Whether "data" takes a singular or plural verb is a common terminology question, as are the spellings "e-mail" and "web site". One set of answers is to write "data is" unless the publication requires the plural "data are", to drop the hyphen for "email", and to close up "website" into a single word. Those choices are entries in the preferred terms list of the brand-review skill, included in Anthropic's Marketing plugin.